Before material produced with Anthropic's advisor plugin goes directly to clients, investors or the public, it is meant to receive whatever review and approval the user's firm requires. Separately, any content that came from a third-party provider stays under that provider's terms and restrictions. Both conditions are written into the disclosure for the Claude for Financial Advisors plugin.